The four web tool settings `allowed_domains`, `blocked_domains`, `max_content_tokens` and `user_location` do not all apply to the same Claude Managed Agents tools. The two domain lists work on `web_search` and on `web_fetch`. `max_content_tokens` belongs to `web_fetch` alone, and `user_location` belongs to `web_search` alone. They also differ in the Claude Console: the agent form has controls for the allow and block lists, while `user_location` and `max_content_tokens` are set in the agent's Raw view.